**Create workspace**, on the Workspaces page of the Claude Console, is where a company offering Enterprise Frontier Safeguards (EFS) to its customers builds a workspace with EFS on. In that flow, the Organization Admin selects **Enterprise Frontier Safeguards** and chooses the company's bucket for both storage settings. A company that uses a customer-managed key also selects the key there.